**Q: I run IT for a company that has Claude Desktop on a third-party cloud. A colleague mentioned something called usage tags for Cowork. Is that released, and when did it show up?**

It is available as a beta. Anthropic's Claude changelog announced on December 8, 2026 that Cowork usage tags were in beta for organizations running Claude Desktop on a third-party cloud. The entry is filed under the Desktop surface and the IT and admins department, so people in your role are the intended audience. Usage tags are labels, such as client, that people fill in on their Cowork projects, and they let an admin see usage by tag.